Claude Tag once responded to an unexplained deployment at Carvana by improving the logging of the system it was watching. The online car retailer's customer verification team had connected Claude Tag to its Slack channel for releases and errors. According to Anthropic's case study, a strange deployment came through one weekend that the existing logs could not explain, and Claude Tag opened a pull request to add better logging.